Mei is designing on-demand tool lookup for a warehouse agent, but her team hasn't settled on keyword search, embeddings or a helper model. She fears the whole design must wait for that decision.

It need not wait. A common implementation of progressive discovery in a Model Context Protocol (MCP) host has three layers. In the catalog layer, the model searches available capabilities through a meta-tool such as `search_tools`. In the inspect layer, it fetches the full definition of one candidate tool, for example through `get_tool_details`. In the execute layer, it calls that tool with full knowledge of its interface, having loaded only the definitions it needed. The layered principle applies regardless of retrieval mechanism. Strategies such as embeddings or subagents (secondary models that select tools) substitute a different retrieval mechanism in the catalog layer, so Mei can build the structure now.